Counting the objects under `review-notices/` in an Amazon S3 Case bucket can give a lower total than the number of Safety Notices (requests to respond, warnings, and questions) that Anthropic issued in Enterprise Frontier Safeguards (beta). Only some notices become files. Each such file takes its name from an ID starting with `rvn_`, and its contents stay as first written. For the full set of notices, query the Safety Cases API.